Tab, Enter, and F6 or Esc were the keys for moving in and out of a live artifact in Cowork once Claude Desktop v18.19841.1 shipped on 2026-12-01. Tab moved to the artifact, Enter went inside it, and either F6 or Esc returned. Designs and slide decks gained this keyboard access as well, with the condition that the app was part of a third-party deployment.